**Q: How does the clinic memo skill know which state we practice in, and where does it get the client's facts?**

Those come from two different places. The `memo` skill in the legal-clinic plugin (Claude for Law School Clinics, in Anthropic's anthropics/claude-for-legal repository) tells Claude to load this configuration file first:

```
~/.claude/plugins/config/claude-for-legal/legal-clinic/CLAUDE.md
```

That file supplies the clinic's practice areas, its jurisdiction and its supervision style. For the facts of the particular matter, the skill directs Claude to read the intake summary and the case notes, which it then uses to frame the legal questions that the case presents.